**I set `Fallbacks = new Default()` in my C# request, so I deleted my refusal handling. Every decline gets answered by some other model now, right?**

Put that handling back. With the `"default"` form of server-side refusal fallback, the outcome depends on the category of the decline. If the category has a recommended fallback model, that model re-serves the request inside the same call, with no second request from your code. In any other category the refusal stands, so keep checking for `StopReason == "refusal"`.

Confirm as well that your Anthropic C# SDK call goes through `client.Beta.Messages` with `Betas = ["server-side-fallback-2026-07-01"]`, since the feature is beta. It is documented only for the Claude API and Claude Models on Google Cloud (Anthropic managed).